`/team-chat/user-demo` and `/team-chat/bot-demo` are the current demo pages in the app covered by the Zoom plugin's Team Chat preflight runbook, found in anthropics/knowledge-work-plugins. The API path `/team-chat/api/*` should resolve through the app routes and reverse proxy. If the browser is still calling the old routes, `/api/channel/*`, and gets 404 responses, the runbook offers two fixes: update the frontend or keep compatibility routes.